DeleteMemory removes one memory, a text document in a Claude Managed Agents (beta) memory store:

```
DELETE /v1/memory_stores/{memory_store_id}/memories/{memory_id}
```

It takes an optional parameter, `expected_content_sha256`. It doesn't take the `precondition` object, which only the update operation (UpdateMemory) accepts, so a content hash on a delete goes in `expected_content_sha256`.